**At what time of day does Claude Enterprise delete expired data?**

*Q: I like to know exact timing. With a 30-day retention period on Claude Enterprise, is a chat removed at the same hour as its last message, or at some fixed time in my local zone?*

A: Neither. Deletion under Claude Enterprise custom data retention happens at midnight UTC on the scheduled day. Take a conversation whose last message was sent at 3PM UTC on March 1, with a 30-day retention period: it is deleted at midnight UTC on March 31. The time is fixed in UTC, so convert it to your own zone when you tell colleagues the cutoff. After deletion, the conversation cannot be recovered.